Any organization that deploys AI agents has two reasons to care about faster exploitation, in Anthropic's view. One concerns the agents, which bring autonomy to interpret goals, select tools, and execute multi-step operations. The other concerns what lies beneath them, since agent infrastructure faces AI-accelerated offense just as the organization's other systems do. Anthropic lays out this double exposure in its guide "Zero Trust for AI agents."